**Plan mode on a terminal resume in Claude Code**

Plan mode (`plan`) is a Claude Code permission mode that survives a terminal resume. A session that ended in it comes back in plan mode with `claude --continue`, `claude --resume <session-id>`, or `claude --resume <name>` matching one session, run without `-p`.

Three conditions make the session start in the permission mode a new session would use instead: you pass `--fork-session`, which resumes a copy of the conversation; a deny rule removes the `ExitPlanMode` tool; or the `permissions.denyInsteadOfPrompting` setting is on. `--permission-mode` and `--dangerously-skip-permissions` also override the restored mode.